**Q: How does the `ip-legal` portfolio register record when a US patent expires and which fee level applies?**

The US patent entry in the register template of the `/ip-legal:portfolio` skill, from Anthropic's claude-for-legal repository, has a field for each. `expiration_date` is set at 20 years from the earliest non-provisional filing, so it is not counted from the grant date. `entity_size` is large, small or micro, and that value drives the USPTO fees.

```yaml
expiration_date: "[YYYY-MM-DD]"            # 20 years from earliest non-provisional filing
entity_size: "large"                       # large / small / micro (drives USPTO fees)
```

The same entry's 3.5-year maintenance fee deadline carries the action "Pay maintenance fee (small/micro entity if applicable)".